Professor Adaeze Nwosu supervises a law school immigration clinic. Her students have AI tools for intake and drafting, and she wants those tools to reflect how she runs an immigration practice and how she teaches. The build-guide skill exists for this job. It is part of the legal-clinic plugin in Anthropic's claude-for-legal GitHub repository, and she runs it like this:

```
/legal-clinic:build-guide
```

The skill helps a supervising attorney author or revise a guide for one practice area. That guide configures how the plugin's student-facing skills behave. The command accepts an optional practice-area argument, such as "immigration" or "housing", so she can name her area when she starts:

```
/legal-clinic:build-guide immigration
```

If she later wants to change her teaching approach or tune the skills for her clinic type, the same skill handles the revision.